Picture an agent that writes a script, runs it, and edits files using bash commands. Built as a loop on the Messages API, it depends on a sandbox that you provision yourself for the code it generates. Moved to Claude Managed Agents, which is in beta, it has its bash, file operations, and code execution handled by a component of the session called the session sandbox.